Say one Claude Enterprise MCP tunnel has an install deployed with Helm and another deployed with Docker Compose. The engineer addresses them separately: the Helm install through its name and cluster context, the Docker Compose install through its deployment directory. Each install's own identifiers apply, not those of a neighboring install. This per-install targeting is how you print each certificate authority (CA) fingerprint in the tunnel check's **List the CAs in use** step.